Reviewing a proposed helper for the Anthropic Python SDK, Sam spots three problems. It duplicates something an existing function does, it asks for an identifier although the caller already has the whole record in hand, and its author plans to polish the argument names after release.

The CLAUDE.md guide in anthropics/anthropic-sdk-python has a rule for each.

- **One way to do each thing.** A second public function or parameter that does what an existing one already does isn't added.
- **Take the object, not its id.** When a helper needs data that the caller already holds as an object, the parameter is that object. Taking only the id forces the helper to fetch the same thing again.
- **Settle parameter names before a helper ships.** Keyword names are part of the public contract, so the polishing has to happen now.